**Improving cell type label transfer in scvi-tools**

A `prediction_score` under 0.5 is the cutoff for relabeling a cell's `cell_type` as "Unknown" when transferred labels look unreliable. Two other steps go with it: inspecting how the `cell_type` labels are distributed, and giving the base model more training. That means `scvi_model.train(max_epochs=300)` first, then `scvi.model.SCANVI.from_scvi_model(scvi_model, labels_key="cell_type")`, then `scanvi_model.train(max_epochs=100)`. Anthropic's Bio-Research plugin (anthropics/knowledge-work-plugins) gives this advice in its scvi-tools troubleshooting guide for the scANVI model.